**My citation loop crashes on some blocks but not others**

*`foreach (var citation in text.Citations)` runs fine for part of Claude's answer and then throws a null reference. I expected an empty list when there's nothing to cite.*

An uncited block doesn't give you an empty list. In the Claude API C# SDK, `TextBlock.Citations` is null when that response block cites nothing, so the loop needs a null guard. Coalescing to an empty collection does it in one line:

```csharp
foreach (var block in response.Content)
{
    if (!block.TryPickText(out var text)) continue;
    Console.WriteLine(text.Text);

    foreach (var citation in text.Citations ?? [])
    {
        if (citation.Value is CitationCharLocation c)
            Console.WriteLine(c.CitedText);
    }
}
```

With `?? []`, blocks without citations still print their text and the inner loop runs zero times.